**How `inputRequests` decides when a client retries**

The `inputRequests` field of an `InputRequiredResult` tells an MCP client whether it has work to do before trying again. In the Multi Round-Trip Requests pattern of the 2026-07-28 specification, a client that finds this map of server requests in the result MUST construct the requested inputs before it retries the original request. A client that receives a result without the field MAY retry the original request immediately.